**Q: I like my claude.ai skills, but I don't want them downloaded into Claude Code on one particular laptop. Is there a per-machine switch?**

Yes. Set `syncClaudeAiSkills` to `false` in your Claude Code user settings on that laptop:

```json
{
  "syncClaudeAiSkills": false
}
```

Claude Code then stops downloading the skills from your claude.ai account in that machine's terminal sessions. An organization can set the same `syncClaudeAiSkills` key in managed settings. A separate, broader control also exists for organizations: turning off the **Plugins and skills** setting on claude.ai stops syncing for everyone.